# Three workspace arrangements compared: EFS, Anthropic-managed storage and Legacy ZDR

A workspace's data arrangement determines what Anthropic stores and which models and programs the workspace can use. Three arrangements are easy to confuse: Enterprise Frontier Safeguards (EFS, in beta), Anthropic-managed storage, and Legacy ZDR, where ZDR stands for Zero Data Retention.

| Arrangement | Key point about data | Models that require data retention |
|---|---|---|
| EFS | Sealed Safety Data is written to storage the customer owns, so EFS is ZDR | Requests can be sent from here |
| Anthropic-managed storage | Anthropic stores encrypted copies of prompts and responses | Requests can be sent from here |
| Legacy ZDR | A separate arrangement from EFS | Requests fail unless Anthropic has authorized the organization to use that model under Legacy ZDR |

The second row is where Enterprise Data Controls belongs. A workspace with Enterprise Data Controls stays on Anthropic-managed storage, and the location of Sealed Safety Data is the main thing that separates it from EFS. Such a workspace is not on EFS, because encrypted copies of its prompts and responses are held by Anthropic. On Claude Platform, the organization can still gain more control over its data by using a customer-managed key and by turning off Anthropic Human Review.

The Cyber Verification Program also treats EFS and Legacy ZDR differently. EFS supports it on some platforms. An organization on Legacy ZDR needs a data retention exemption, and that exemption must cover the program.